`IZoomVideoSDKVideoHelper` and `IZoomVideoSDKAudioHelper` are the video and audio core helpers of the Zoom Video SDK for Windows, as listed by the partner-built Zoom plugin (anthropics/knowledge-work-plugins). The video helper's camera list holds `IZoomVideoSDKCameraDevice` items, each with `getDeviceId()`, `getDeviceName()` and `isSelectedDevice()`.

```
IZoomVideoSDKVideoHelper
  startVideo() / stopVideo()
  switchCamera(deviceId)
  getCameraList()
  startVideoCanvasPreview(hwnd, aspect, resolution)

IZoomVideoSDKAudioHelper
  startAudio() / stopAudio()
  muteAudio(user) / unmuteAudio(user)
  getMicList()
  getSpeakerList()
  selectMic() / selectSpeaker()
```